**Decision guide: matching a video task to the VideoDB connector for Claude**

**Where is the video?** After connecting a VideoDB account, a user shares a public link or asks Claude, "What's in my VideoDB library?" When the file sits on the user's computer, it must be uploaded at console.videodb.io first. When the video is a live RTSP feed, the connector can connect it for continuous analysis and indexing.

**What is needed from it?**

- *An answer or a summary.* VideoDB's listing says that these come supported by playable clips showing the relevant moments.
- *A visual breakdown.* Scenes, actions and on-screen text are analyzed one shot at a time. A video without speech qualifies too.
- *An inventory of footage.* The connector builds shot lists with fields such as location, shot size, subjects and activities, and it locates relevant footage throughout the library.
- *The spoken words.* Speech is transcribed into text with timestamps, transcripts can be retrieved, and subtitles can be burned into the video.
- *A changed video.* Editing covers trimming, adding text or images, adding existing audio tracks, and reframing for Shorts and Reels.
- *Notice of events on a live feed.* Alerts go to a webhook that the user sets up, and recorded moments can be searched.

**How should an edit be delivered?** There are two options: streaming the result or requesting an MP4 export.